**Should I write a cleanup job for files I store with Claude?**

*I'm pretty new here. My script uploads a fresh CSV every morning and never removes the old ones. Does anything tidy them up for me?*

Only two things end the life of a file stored through Claude's Files API (`/v1/files`): someone explicitly deletes it, or it reaches its configured expiration. Until one of those happens, each CSV is retained. The Files API is not eligible for zero data retention, so don't expect uploads to disappear after a request has used them.

A cleanup job is reasonable unless an expiration already covers your files. Listing and deleting files are both free operations, and an organization that reaches the 1 TB storage limit gets a 400 error.